Watching `list_cost` in a loop and firing `user.interrupt` at some threshold looks like a workable way to stop a Claude Managed Agents session from overspending, but it puts enforcement in the wrong place. The platform can compare cost with a cap itself, and it does so before every model request. To get that behavior, create the session with a budget and keep the usage figures for reporting.